Grading a deep research agent takes a standard for what a good answer contains. One approach scores each task on binary rubrics derived from experts, and that is the design of DeepResearch Bench II by Li et al. (2026, arXiv:2601.08536), which spans 22 domains with 132 tasks. When Anthropic used it to weigh cost against quality, it took a 50-task subset split equally between Chinese and English and had Claude Opus 4.6 grade the runs. That judge differs from the original and may prefer the house style, and the resulting numbers are not leaderboard-comparable.